Knitters writing to a pattern website complain that some tutorials lack a materials section, while others change their wording halfway through. Claude drafts and saves each tutorial in one pass, and the developer wants a review step before anything is saved.

Anthropic's example content review process for an Agent Skill (instructions in `SKILL.md` that Claude reads when they become relevant) needs no scripts and has five steps. First, Claude drafts the content following `STYLE_GUIDE.md`. Second, it reviews the draft against a checklist: terminology is consistent, examples follow the standard format, and all required sections are present. Third, if it finds issues, it notes each one with a specific section reference, revises, and reviews the checklist again. Fourth, it proceeds only when all requirements are met. Fifth, it finalizes and saves the document.

A missing materials section would fail the checklist's third item, and shifting vocabulary would fail the first.